**To copy a Zoom Contact Center role, I put the role ID in the URL before `duplicate`, the same way I do when removing privileges. Correct?**

Only the privileges call works that way. The path for duplicating a role has no `{roleId}` segment, while the path for deleting role privileges does. The Contact Center reference in the partner-built Zoom plugin (`anthropics/knowledge-work-plugins`) lists both under the Roles tag:

```
POST /contact_center/roles/duplicate
DELETE /contact_center/roles/{roleId}/privileges
```

The POST duplicates a role under the operation ID `Duplicatearole`. The DELETE removes role privileges under the operation ID `Deleteroleprivileges`. Zoom defines scope names per operation, so confirm the exact scopes for each call on its Zoom API Hub operation page.